To rescue broken output, the developer of a wedding seating planner wrote a patch that appends missing brackets and then retries in a loop. Her requests go to Claude through the OpenAI SDK compatibility layer with `response_format`, the field that requests JSON under a schema.

The signal to read is `finish_reason`. When it equals `"length"`, the JSON can be cut short or absent, and on models later than Claude 5.5 the value can also mean that the response doesn't match the schema. Patching such output is the wrong move.

She should discard the response and send the request again with a higher `max_tokens` or `max_completion_tokens`. If the second attempt also ends with `"length"`, the loop should stop. At that point she checks whether the prompt and the schema ask for the same keys and values.